**I'm capacity-planning a Compliance API integration with a single token bucket set to 600 per minute. Does one bucket model everything?**

One bucket models only the shared limit. Some requests also count against another limit for each parent organization, and any of these can produce a 429:

- The remote session endpoints, which cover sessions that run in the cloud, carry a second request budget.
- The remote session list has a lower limit for requests with `order_by=updated_at`.
- The Security posture endpoint has a lower limit of its own.
- A project or file delete in the new projects experience can exhaust a separate delete budget.

The local session endpoints, for sessions on users' machines, count only against the shared 600 requests per minute.